**How do I stop Claude Code from re-cloning a plugin marketplace when the git host is unreachable? And does that work for one I haven't added yet?**

Set `CLAUDE_CODE_PLUGIN_KEEP_MARKETPLACE_ON_FAILURE`. Claude Code then keeps your existing checkout and skips the re-clone when it can't reach the host. In Bash or Zsh:

```bash
export CLAUDE_CODE_PLUGIN_KEEP_MARKETPLACE_ON_FAILURE=1
```

In PowerShell:

```powershell
$env:CLAUDE_CODE_PLUGIN_KEEP_MARKETPLACE_ON_FAILURE = "1"
```

It won't help with a marketplace you haven't added. The skip happens only when the checkout already contains `.claude-plugin/marketplace.json`. If the marketplace was never cloned, or its clone stopped partway, Claude Code still attempts the clone. Add the marketplace once while you're online first.